**Should you contact the customer about a spend error?**

It depends on whose limit was reached. Under the linked billing beta on the Claude API, a customer's spend cap for your app, their organization's monthly spend limit or their credit balance produces a 402 `linked_organization_spend_limit_reached`, and someone with their Admin or Billing role can check those in the Claude Console. Asking them to raise a cap achieves nothing when the limit is your own usage tier's monthly spend cap, which is reported as 429 `enforced_spend_limit_reached`.